# Glossary: latency levers on the Claude API

**Latency lever.** A change to a Claude API application that is made to save seconds. Levers are grouped by what each one puts at risk, and there are three groups.

**Request and display settings.** Caching, streaming and thinking display. These aim to shorten the wait, or the share of the wait that a person sees, while the model keeps every ability it had.

**Loop and output changes.** Changes to input tokens, to the agent loop and to output tokens. After one of these, the model sees something different or writes something different, so its answers can change too.

**Tradeoffs.** Fast mode, effort, model choice, thinking off, and limits on the longest task. Each buys seconds and pays with dollars, capability or answers.

**Default test order.** Request and display settings come first, loop and output changes second, and tradeoffs third. This sequence applies only when neither the user's request nor the profile of the workload sets another one. A profile that points straight at output length, for example, can move that lever to the front.

**Eval.** The test of an application on its own workload. All three groups go through it, including request and display settings, even though those are meant to leave the model's abilities alone.

**Expectation.** A statement of which way a lever moves the wait. It gives direction and no size, because the number of seconds depends on the model, the workload, traffic load, time of day and the network. A figure measured on one application is therefore no promise for another.